How much account-link bookkeeping does a board-game café's table-booking site need? Its developer only reads a guest's details at the moment of login with a Claude account.

In that case, the plain flow for signing users in is enough. Signing in with Claude (beta, on Claude Platform) also has sign-in connections, the records of lasting links between an app and users' Claude accounts. They become relevant in four situations:

* The app stores refresh tokens for its users.
* A user asks whether the app is linked to their account.
* Access must end for one user, such as after a token leaks.
* A refresh that worked before now returns an error.

A different case again is an organization that linked the app for billing. That organization is managed as a linked customer.